Who does what in a recommended Claude Managed Agents deployment? The Anthropic CLI (`ant`) creates agents and environments and applies updates to them. The application, such as a service written with the Anthropic Go SDK, holds on to the agent ID and opens sessions with it. These two responsibilities have names: create and update operations form the control plane, and running sessions against the stored ID forms the data plane.